When something is wrong in Claude Code and none of the usual troubleshooting fixes describe it, start by checking the setup and the MCP servers. For a general checkup of your setup, type `/doctor` at the Claude Code prompt. To see the status of your MCP servers, the command is `/mcp`. If `claude` won't start at all, use `claude doctor` from your shell instead.